The Users API reference of the Zoom plugin, in the `partner-built` folder of Anthropic's knowledge-work-plugins repository, is meant for endpoint discovery and inventory. Its methods and paths are generated from the `paths` object of the official Zoom API Hub document. The file draws a line between itself and the plugin's examples: "Use `../examples/` for orchestration patterns, not as the canonical source of path names."